# Timeline: a laptop lid closes during a Managed Agents approval

A developer runs a desktop client for a Claude Managed Agents session. The client reads live output from `GET /v1/sessions/{id}/events/stream`, the primary way to receive agent events in real time.

**10:02.** The agent emits `agent.tool_use` for a call whose `evaluated_permission` is `ask`. The call stays pending until the client sends `user.tool_confirmation`. Had it been a custom tool's call, the resolving event would have been `user.custom_tool_result`.

**10:02, seconds earlier.** The developer had closed the laptop, and the stream dropped before the event arrived.

**10:03.** The session idles, waiting on the client with `stop_reason: requires_action`.

**10:40.** The laptop wakes and the client reopens the stream. The SSE stream has no replay, so the missed call never appears and the client has nothing to confirm. The session is deadlocked. A pending `agent.mcp_tool_use` or `agent.custom_tool_use` leads to the same outcome.

**10:42.** The developer types "are you there?" and the `user.message` returns a 400. A session at `requires_action` accepts only settle events, the events that resolve what is pending. A session with async tools is the exception, and this one has none.

**What the client should have done at 10:40**, and on its first connection as well:

1. Open `GET /v1/sessions/{id}/events/stream`.
2. Fetch `GET /v1/sessions/{id}/events`.
3. Dedupe the two by event ID.
4. Proceed, which here means showing the approval prompt and sending `user.tool_confirmation`.

The SDK exposes the stream and the listing as `sessions.events.stream()` and `sessions.events.list()`, and these are preferred over hand-rolled HTTP.